Step 1 of send mode in the ip-legal takedown skill (Anthropic's claude-for-legal repository) identifies the copyrighted work behind a DMCA notice. It asks for the work's title or description, its US Copyright Office registration number and date if it has them, whether the work is owned outright or held under an exclusive license with takedown authority, and whether this use or a broader use that might cover it was ever licensed. The skill wants ownership and authority clearly on the record before drafting, since it says those are the first things §512(f) cases look at.